An on-call engineer asks the email assistant to flag urgent support mail from the last 2 hours, clicks the button, and finds that messages from last night were flagged too.

This comes from how the urgent-support action in the email-agent demo (anthropics/claude-agent-sdk-demos) builds its search. An action is a one-click chat operation with a TypeScript handler, and this one takes an `hoursBack` number but queries in whole days, rounding up:

```typescript
const query = `to:support@company.com newer_than:${Math.ceil(hoursBack / 24)}d`;
const emails = await context.emailAPI.searchWithGmailQuery(query);
```

With `hoursBack` set to 2, `Math.ceil(2 / 24)` is 1, so the query becomes `newer_than:1d`. Any value below 24 still searches a full day of email, and 30 hours becomes 2 days. To get a true two-hour window, the engineer would add code that filters the results by each email's `received_at` before labeling.